# The path of a span, from Claude API request to observability platform

A span is one record in a trace. With OpenTelemetry export, the Claude API can produce a span for every model request and for every tool use that it runs, covering Messages API requests and Managed Agents sessions. The application's code stays as it is.

**Where the span goes.** Delivery depends on a *destination*, which supplies two things: the location of an observability platform's OTLP (OpenTelemetry Protocol) endpoint, and the means of authenticating with it. After an organization adds one, Anthropic sends traces of that organization's Claude Platform activity to the third-party endpoint, in accordance with the organization's provider terms and access controls.

**Which spans travel, and with what.** Two destination settings answer this. **Workspaces** determines whose spans are delivered, with the options **All**, **Selected**, and **All except**. **Span content**, found in the **Traces** section, is either **Metadata only** or **Full content**. A destination set to **Selected** and **Metadata only**, for instance, gets metadata spans from just the chosen workspaces.

**Retention on the Anthropic side.** The feature is eligible for zero data retention (ZDR), though restrictions apply to Covered Models. A span inherits the ZDR eligibility of whichever feature produced it, so eligibility is judged feature by feature. HIPAA organizations can export metadata.

**After arrival.** Delivered data sits outside Anthropic, with the service that the organization picked, and that service's retention and access controls govern it.

**A separate route.** Spans created by an SDK follow another path: they move directly from the developer's environment to the developer's exporter.